A catering company sends clients a PDF menu proposal, priced by its own portion and staffing formulas. The developer is unsure how much of that know-how she has to write herself.

Only the formulas. Claude Managed Agents offers two kinds of skill, a reusable resource that gives an agent domain expertise. Pre-built Anthropic skills cover common document tasks (PowerPoint, Excel, Word, PDF) and are referenced by name: `pptx`, `xlsx`, `docx` or `pdf`. Custom skills are created in her organization through the Skills API and referenced by the `skill_id` it provides. With the Python SDK:

```python
agent = client.beta.agents.create(
    name="Menu Agent",
    model="claude-opus-5-6",
    system="You draft catering proposals.",
    skills=[
        {"type": "anthropic", "skill_id": "pdf"},
        {"type": "custom", "skill_id": "skill_abc123", "version": "latest"},
    ]
)
```

On both kinds, `version` is optional and defaults to `"latest"`.